**Our identity provider says one of the requested scopes is unsupported when people sign in to Claude apps gateway. Can I change what the gateway asks for?**

Yes. The gateway's OpenID Connect (OIDC) request uses the scopes in `oidc.scopes` in `gateway.yaml`, and when you don't set that key it requests the default, `openid profile email offline_access`. An identity provider (IdP) that rejects scopes it doesn't recognize will answer with an unknown or unsupported scope error if any of those four is foreign to it.

Set `oidc.scopes` to exactly the scopes your IdP accepts. Whatever you trim, `openid` has to stay in the list. Be careful about removing `offline_access` too, since sessions stop renewing silently without it.